Configuring Claude API requests from Go can happen at two levels: once for a whole client, or separately for a single call. The Anthropic Go SDK serves both levels with the same values. You pass them to `anthropic.NewClient(...)` for client-wide effect, or append them after the params, as in `client.Messages.New(ctx, params, opts...)`. This design is the functional options pattern. The values come from functions in the `option` package, and their type is `RequestOption`, a closure that changes a `RequestConfig`.